**A checklist when the policy program is reported as failed**

Yuki's team keeps its policy program on a network share, and some mornings Claude Code won't start. She wants every condition that counts as a failure of a `policyHelper`, the executable that computes Claude Code's managed settings.

A run fails when:

- `path` breaks the path rules (absolute, normalized, and on Windows a drive-letter or UNC path ending in `.exe`).
- No regular file is at `path`.
- The helper exits non-zero, is still running when `timeoutMs` elapses, or doesn't start, for example because it isn't executable.
- It writes more than 1 MiB to stdout or to stderr.
- stdout isn't a single JSON object, or `managedSettings` has a schema violation Claude Code can't repair.

The file check happens within the same `timeoutMs` budget, so an unresponsive network mount like Yuki's can fail the run.